**Q: I inherited an old Python service that calls Claude through Text Completions and sets `compaction_control` on a tool runner. Deprecated things usually linger, so I can bump the SDK to 1.0 and clean up later, can't I?**

No, the cleanup has to come first. Anthropic's Python SDK v1.0, released on August 20, 2026, removed long-deprecated features outright, and both of yours were among them: the legacy Text Completions API and the tool runner's client-side `compaction_control`.

Search the service for sampling arguments as well. The same release dropped the `temperature`, `top_p`, and `top_k` parameters from the SDK's Messages methods.

Other long-deprecated features may also be gone, so read the v1 migration guide in the `anthropic-sdk-python` repository. It lists every change with before-and-after snippets.